**My understanding is that the standard filters in the data-context-extractor example are meant to be applied by default, every time. Correct?**

Correct, with one exception built in. The example skill generated by `data-context-extractor`, in the `data` plugin of Anthropic's anthropics/knowledge-work-plugins repository, says under Standard Filters: "Always apply these filters unless explicitly told otherwise". It supplies them as copy-paste SQL `WHERE` clauses for the fictional company ShopCo:

```sql
-- Exclude test and internal orders
WHERE order_status != 'TEST'
  AND customer_type != 'INTERNAL'
  AND is_employee_order = FALSE

-- Exclude cancelled orders for revenue metrics
  AND order_status NOT IN ('CANCELLED', 'FRAUDULENT')
```

The first three conditions remove test, internal and employee orders. The last one removes cancelled and fraudulent orders and is labeled as being for revenue metrics.